**Anthropic builds the Claude apps gateway, so I figure it always phones home with our prompts and usage numbers. True?**

Not according to Anthropic. The Claude apps gateway does not send inference traffic or usage data to Anthropic unless you configure it to use the Claude API. The gateway is a self-hosted control plane for Claude Code, and it can route inference to the Claude API, Amazon Bedrock, or Google Cloud, so the outcome depends on which of these you set up. Usage metrics are relayed over OTLP to a collector that you configure in your own network.